**Q: Say I kicked off a Common Room enrollment yesterday in a different chat. Can I ask Claude today whether it went through, or why one person failed?**

You can. The contact-actions skill in the Common Room plugin handles questions like "did that go through" or "why did [contact] fail" for runs not started in the current conversation. It has Claude read the action log with `commonroom_list_action_logs` in one of three ways: by `contactId`, by `mine`, or by `workflowId`. Claude finds a workflow's ID by name with `commonroom_list_workflows`. The summary uses the same results format as a fresh run: Succeeded, Failed and Pending counts, plus a table of failure reason, contacts and fix.